**Worked example: making a manual-lookup assistant accurate first, then fast**

A team builds an assistant on the Claude API that answers technicians' questions from equipment manuals. They have two goals, fewer hallucinations (claims the manual doesn't support) and quicker replies, and they take them in that order, because a prompt should work well without constraints before latency work begins.

**Stage one: accuracy.** The team applies three techniques for minimizing hallucinations in Claude's outputs. They allow Claude to express uncertainty, ground its responses in direct quotes, and verify its claims with citations. Their prompt reads:

```
Answer from the manual below. Quote the passages that support
your answer and cite the section for each claim. If the manual
doesn't settle the question, say that you are unsure.
```

**Stage two: speed.** With good answers as a reference point, they try Claude Haiku 5.5, which offers the fastest response times, at `low` effort, its cheapest and fastest level. The Python SDK call leaves room in `max_tokens` for thinking:

```python
import anthropic

client = anthropic.Anthropic()

message = client.messages.create(
    model="claude-haiku-5-5",
    max_tokens=1024,
    output_config={"effort": "low"},
    messages=[{"role": "user", "content": "[prompt, manual and question]"}],
)
print(next(block.text for block in message.content if block.type == "text"))
```

**Stage three: checking the trade.** The team copies the method of the runnable Claude Cookbook notebook "latency optimization on the Claude API". That notebook builds a latency eval for a sample agent, applies techniques one by one, and confirms that output quality remains above a threshold. They change only the model setup in this round and compare the answers against stage one. They also plan to run `/claude-api latency-optimize` in Claude Code, which shares the notebook's concern for quality by testing changes that shorten the wait without lowering it.